A teaching assistant is preparing a lab in which students let Claude look up data through their own Python functions. He wants everyone to send an identical request, so that their results are comparable.

He can adopt the request from the traditional tool calling loop in the Claude Cookbook tutorial on programmatic tool calling (November 24, 2025). In traditional tool calling, the application runs each tool that Claude asks for and then calls the model again. Every pass through the loop makes this Anthropic Python SDK call:

```python
client = anthropic.Anthropic()
MODEL = "claude-sonnet-4-6"

response = client.beta.messages.create(
    model=MODEL,
    max_tokens=4000,
    tools=tools,
    messages=messages,
    betas=["advanced-tool-use-2025-11-20"],
)
```

Here `tools` is the list of tool definitions and `messages` is the growing conversation. The call goes through the beta client with the `advanced-tool-use-2025-11-20` beta. The tutorial requires Python 3.11 or higher and SDK version 0.72 or later.